An engineering manager has four jobs on Monday's list: get a failing test suite to pass, start a brand-new service, choose between two interface designs and trace a bug in production. He wants to know which ones to hand to a repeating Claude Code loop.

The Ralph Loop plugin's README sorts them. Ralph, the technique of feeding the same prompt back until completion, is good for well-defined tasks with clear success criteria, tasks needing iteration and refinement such as getting tests to pass, greenfield projects where the user can walk away, and tasks with automatic verification such as tests or linters. The test suite and the new service fit.

It is not good for tasks requiring human judgment or design decisions, one-shot operations, tasks with unclear success criteria, or production debugging. The design choice stays with people, and for the production bug the README says to use targeted debugging instead.